Data privacy is the Claude Console page where self-serve HIPAA enablement for the Claude API begins, and its address is `platform.claude.com/data-controls/privacy`. Organization admins with the HIPAA management permission see a **HIPAA compliance** card on it. When the address opens a different page, the card is on that page instead. If that page has a dropdown menu at the top and no card is showing, select **Organization**. Enabling HIPAA readiness is permanent, and an administrator can't disable it.